One CloudFormation stack or one Terraform folder per bucket is the rule when an organization connects several buckets from a single AWS account to Claude. Three buckets set up with Terraform, for example, call for three folders. The rule belongs to customer-owned storage in Enterprise Frontier Safeguards, Anthropic's beta Zero Data Retention offering, which permits multiple connected buckets within one account.